`{"type": "create"}` is the `thread` value that opens a message thread, a short-lived server-side conversation in the Claude Messages API (beta). The rest of the request stays as it is today: the whole conversation, `system`, and `tools` if you use any. The `message-threads-2026-08-12` beta header is also required. The API then stores the conversation, Claude's reply included, under the response's `id`. In the Python SDK:

```python
import anthropic

client = anthropic.Anthropic()

first = client.beta.messages.create(
    model="claude-opus-5-6",
    max_tokens=1024,
    system="You help users plan home repairs.",
    messages=[{"role": "user", "content": "My kitchen faucet drips."}],
    thread={"type": "create"},
    betas=["message-threads-2026-08-12"],
)
```